**Choosing OAuth scopes for the GitHub connector**

An administrator who wants different GitHub OAuth scopes from the defaults in Claude Desktop on 3P (third-party) writes them as one space-separated string. That string is the `scope` field of the GitHub entry in `managedMcpServers`, and the same entry must carry a `clientId`. For a GitHub App, the scopes come from the app's registration, and anything written in `scope` has no effect.